A food-truck permit helper batches its uploads to Claude once a week and skips inventory checks, all because its solo developer believes that every file call adds a charge. Meanwhile, each user question attaches the full municipal handbook without a second thought.

The cost sits on the other side. In Claude's Files API, file operations such as upload, list and delete are free. Billing happens when file content is used in a message, where it counts as input tokens. In the Claude API TypeScript SDK (0.119.0 or later, no beta header):

```typescript
// Free
for await (const f of client.files.list()) console.log(f.filename);
await client.files.delete("file_011CNha8iCJcU1wXNR6q4V8w");

// Content billed as input tokens once sent in client.messages.create
const block = { type: "document", source: { type: "file", file_id: uploaded.id } };
```

She can drop the weekly batching and look instead at which questions really need the handbook. The Files API is not available on Amazon Bedrock or Google Vertex AI.